**Does the thinking-block 400 depend on the account?**

On four Claude API models it does not. Take an application that edits a tool's entry in `tools[]` mid-conversation and then resends the history with its earlier thinking blocks, which the edit has invalidated. Any account doing this receives a 400 on Claude Mythos 5.2, Claude Fable 5.2, Claude Sonnet 5.6 or Claude Opus 5.6. Moving to a different model is no guarantee, because another model that performs this check might also answer with a 400.